**How to publish skills for Claude users**

A developer who has written skills and opens the developer portal at claude.ai/directory/manage finds two choices under **What would you like to submit?**, and neither is for skills alone. Anthropic's directory lists only MCP connectors, each being one remote MCP server, and plugin bundles. The skills go into a plugin folder in a GitHub repository, and the developer submits that folder as a **Plugin bundle**.